Does Claude Haiku 5.5 take `"disabled"` or `"between_tools"` when a Messages API request asks it not to think first? A few lines with the Anthropic Python SDK answer that before any message is sent, which matters because an unsupported value returns a 400 error.

```python
client = anthropic.Anthropic()

model = client.models.retrieve("claude-haiku-5-5")

if model.capabilities:
    types = model.capabilities.thinking.types
    print("disabled:", types.disabled.supported)
    print("between_tools:", types.between_tools.supported)
```

The `if` line guards the attribute lookups that follow. Both answers come from the Models API field `capabilities.thinking.types`.